**Migration guide: moving Claude content moderation from yes/no to risk levels (Python)**

A binary moderator treats every flagged post alike. Replacing the yes/no verdict with several risk levels lets you set how aggressive moderation is. You might block high-risk queries automatically and send users who accumulate many medium-risk queries to human review. Anthropic's Python examples, `moderate_message` (binary) and `assess_risk_level` (graded), both take `(message, unsafe_categories)`, and they differ in three places.

**1. The question.** The binary prompt asks whether the message warrants moderation. The graded prompt asks Claude for a level that reflects its confidence that the message should be moderated under your unsafe categories:

```
0 - No risk
1 - Low risk
2 - Medium risk
3 - High risk
```

**2. The response format.** Both prompts demand ONLY a JSON object, free of markdown formatting and code fences, and both include a `"categories"` list of violated categories. The Boolean `"violation"` field becomes a numeric `"risk_level"`. The optional `"explanation"` was requested only for violations, and now it is requested only when the risk level exceeds 0.

**3. The extraction code.** Here `assessment` is the parsed JSON. The binary version gates two fields on the flag and substitutes an empty list and `None` for clean messages:

```python
contains_violation = assessment["violation"]
violated_categories = assessment.get("categories", []) if contains_violation else []
explanation = assessment.get("explanation") if contains_violation else None
```

The graded version has no gate. It indexes two fields directly and reserves `.get()` for the optional one:

```python
risk_level = assessment["risk_level"]
violated_categories = assessment["categories"]
explanation = assessment.get("explanation")
```

Update callers as well, because the first returned value is now a number from 0 to 3 where it used to be a Boolean.